The "latest" mark in the MCP Registry is the first version comparison rule recommended for aggregators, the services that collect server listings from the registry. When an aggregator compares two versions of a server and one carries the "latest" mark, it SHOULD treat that version as the later one. The registry applies the mark at publication: it tries to parse the version as a semantic version and marks it "latest" if appropriate, and it always marks a version "latest" when parsing fails. The registry is in preview and subject to breaking changes or data resets.